Finding the cheapest days to fly a route, seeing which seats remain open on one particular flight, pulling live prices for flights and hotels, and opening a trip that another person shared are all tasks a user can do from Claude with one marketplace plugin. The cheapest days appear on a calendar for the route. These lookups belong to SlickTrip.